Two analysts at a grocery co-op report different counts of "frequent shoppers" for March. One pulled the tables a week later than the other, and neither wrote down how the group or the month was defined.

The analysis documentation template in the `/validate-data` skill of Anthropic's Data Analyst plugin records exactly those details:

```markdown
### Data Sources
- Table: [schema.table_name] (as of [date])
- Table: [schema.other_table] (as of [date])
- File: [filename] (source: [where it came from])

### Definitions
- [Metric A]: [Exactly how it's calculated]
- [Segment X]: [Exactly how membership is determined]
- [Time period]: [Start date] to [end date], [timezone]
```

Each table carries an "as of" date, and each file notes where it came from. Definitions state exactly how a metric is calculated, how segment membership is determined, and the start date, end date and timezone of the period. With both write-ups filled in, the analysts can compare them line by line.